# Where Claude shows an MCP App view

An MCP App's interface starts out in the conversation, and some interfaces need more room than that. When the conversation is too small for the app, Claude can show it in a larger area: the side panel or full screen. A dashboard, for example, can remain open beside the conversation while the user goes on chatting with Claude.

The unit that Claude places is a *view*, meaning one rendered instance of the app's UI in Claude. On the web and in Claude Desktop, a view can be in three places, and Claude describes them with two display modes:

| Place | What the user sees | Display mode that Claude reports |
| - | - | - |
| The conversation | The view, inline | `inline` |
| The side panel | The view in a panel, with the conversation still visible next to it | `fullscreen` |
| Full screen | The view filling the chat area | `fullscreen` |

Because the side panel and full screen share the value `fullscreen`, the display mode alone can't tell a view which of the two it occupies. The side panel also isn't available in every organization or conversation.

A view tells Claude which modes it can handle from its own script. The list is called `availableDisplayModes`, and it goes in the second argument of the `App` constructor from the MCP Apps SDK. In TypeScript, a view that works in both modes names both:

```ts
import { App } from "@modelcontextprotocol/ext-apps";

const app = new App(
  { name: "example-app", version: "1.0.0" },
  { availableDisplayModes: ["inline", "fullscreen"] }
);
```

The first argument gives the app's name and version, and the second carries the list of modes.